**I was told the Inference hooks breaker only closes once our server returns allow to Anthropic's probe. True?**

That's too narrow. Either valid verdict, allow or deny, on a recovery check (the synthetic test prompt Anthropic sends to a tripped server) resets the circuit breaker and resumes enforcement. If the check ends in a webhook failure such as a timeout or non-200 status, the breaker stays tripped and Anthropic keeps checking.

There is a manual route as well: an Owner of the Claude Enterprise organization can switch **Enforce verdicts** back on whenever they choose. Be aware that when an Owner changes the configuration, the automatic recovery checks stop.